`web_search_20260209` and `code_execution_20260521` are the two tool types that make up a research agent in the Claude API. Each entry carries a `type` string and a `name`: the first is named `web_search` and the second `code_execution`. Web search finds the sources, and code execution is where Claude analyzes them. The JSON below contains only the `tools` array, which is one part of a full request.

```json
{
  "tools": [
    { "type": "web_search_20260209", "name": "web_search" },
    { "type": "code_execution_20260521", "name": "code_execution" }
  ]
}
```